Mei, a technical writer, keeps one set of packaged instructions for house style and another for release-note formatting. She once tried naming both at the start of a request in Claude Code, saw only the first take effect, and has sent two separate messages ever since.

Her instruction sets are skills invoked as slash commands, and naming several in a row is a stacked invocation. Claude Code 2.1.199 (July 2, 2026) changed stacked invocations to load all leading skills instead of only the first. The pattern is:

```
/skill-a /skill-b do XYZ
```

Mei puts her two skill names at the front and her request after them, all in one message. Two conditions came with the change: it covered leading skills, those at the start of the input, and it loaded up to 5 of them.